Monitoring a portfolio across companies and carrying the firm's playbook into those portfolio companies are the two processes Anthropic considers distinctive to private equity. Where should such a firm start with Claude? Anthropic points to the investment-committee memo, the deal model and the reading of data rooms. The advice belongs to the strategy-by-strategy table in the guide "The AI Investment Firm."